A program coordinator asked Claude to build a small status board with a button that updates tickets in her team's tracker. She hopes the button will spare her the confirmation that appears whenever Claude changes a ticket in conversation.

The board is an artifact, and in Claude Desktop on Claude for Government, artifacts follow the same tool settings as Claude's direct connector calls. A tool that requires approval on every use never runs from an artifact without the user's approval of that call, so she still approves each update. A connector tool that an administrator has switched off is refused when the artifact calls it. For connectors that an administrator adds, these on and off choices are made per tool under **Tool policy** on the Config page, and users' controls for tools set there are locked.